A contract review standards guide is a reference document that Claude writes to capture a firm's review approach for use in a Claude Project. Building one requires three kinds of context at minimum: a review playbook or guidelines, a standard template showing the firm's preferred language, and any lists of prohibited or flagged terms. Fuller reference materials let Claude capture the firm's standards more accurately.